Three scripts at a marina-slip leasing company each call Claude with their own model name, output limit and way of digging text out of the reply. The developer wants one function for all of them.

Anthropic's Python `summarize_document()` example is a template. It accepts the document text and a list of details to extract, and defaults to Claude Opus 5.6 (`claude-opus-5-6`) with `max_tokens=16000`. A shortened version:

```python
import anthropic

client = anthropic.Anthropic()

def summarize_document(
    text, details_to_extract, model="claude-opus-5-6", max_tokens=16000
):
    details = "\n".join(details_to_extract)
    prompt = f"Summarize the following sublease agreement. Focus on these key aspects:\n\n{details}\n\nSublease agreement text:\n{text}"
    response = client.messages.create(
        model=model,
        max_tokens=max_tokens,
        messages=[{"role": "user", "content": prompt}],
    )
    return next(block.text for block in response.content if block.type == "text")
```

The last line selects by type, returning the first block in `response.content` whose `type` is `"text"`. The full example also sets a `system` role and format instructions.